A platform team keeps shared coding conventions in a `CLAUDE.md` file in a separate folder. Their agent is already given that folder as an extra directory, yet the conventions file is not loaded, so someone has been pasting its text into the prompt.

Version 0.2.20 of the Claude Agent SDK for TypeScript added support for loading CLAUDE.md files from directories specified through the `additionalDirectories` option. Naming the directory is not enough. The feature also requires an environment variable, set in the SDK's `env` option:

```
CLAUDE_CODE_ADDITIONAL_DIRECTORIES_CLAUDE_MD=1
```

The team therefore does three things: it runs 0.2.20 or later, keeps the shared folder in `additionalDirectories`, and sets that variable to `1` in `env`. With those in place, the pasted copy can be removed.